Meera writes backend code for a logistics firm and is building a parser for her organization's Claude usage data. She wants to know how many shapes of "who did this" her code must handle, since the one doing the work may not always be a person.

The Claude API's beta organization Analytics reference answers this with `BetaAnalyticsActor`. It is a union, meaning that a value is one of several possible types, and it has four members:

```
BetaAnalyticsActor = BetaAnalyticsReportUserActor or BetaAnalyticsServiceAccountActor or BetaAnalyticsFederatedActor or BetaAnalyticsAPIActor
```

Code that expects only `BetaAnalyticsReportUserActor` would miss three of the four possibilities. Meera therefore gives her parser four branches: one for the report user actor, one for the service account actor, one for the federated actor and one for the API actor.